Someone who knows a user's Entra ID object ID can match a hash that appears on that user's Claude for M365 usage events, since the hash has no salt. It is the same hash that the add-in keys chat history to. The value shows up when the user is signed in to Office, along with the Entra ID tenant ID and the domain part of the email address. These three values are the identifiers from Office on usage events.